An Anthropic organization created through Google Cloud Marketplace doesn't qualify a company to offer Enterprise Frontier Safeguards (EFS) to its end customers. For this beta feature on Claude models on Google Cloud (Google managed), the organization has to be one created as a company on the Claude Console, with you as Organization Admin. On the Google side, you need Owner on a project that is free of production traffic and reserved for end customers with EFS. Users of VPC Service Controls or domain-restricted sharing should consult their Anthropic account team before anything else. These conditions are among the EFS platform prerequisites.